**Code review notes: a local MCP server that wraps git and reads logs**

Suppose a reviewer checks a local MCP server against `local-security.md`, the security reference of the `build-mcpb` skill in Anthropic's `mcp-server-dev` plugin. The server will be packaged as an MCPB bundle, so its process will hold the user's full privileges: it can read whatever files the user can, spawn any process and reach any network endpoint. The reference says tool handlers are the only defense, so the review concentrates on them.

**Finding 1: a branch name passes through a shell.** The handler interpolates input into a command string, a pattern the reference labels catastrophic. The fix passes arguments as an array with no shell involved.

```typescript
// ❌ catastrophic
exec(`git log ${branch}`);

// ✅ array-args, no shell
execFile("git", ["log", branch]);
```

Because this tool wraps a CLI, the complete argv should be built as an array. If the tool accepts flags at all, each one should be validated against an allowlist.

**Finding 2: file reads have no limit.** The reference warns that "Claude will happily ask to read a 4GB log file." Its sample cap reports the file's size and returns only the first million bytes.

```typescript
const MAX_BYTES = 1_000_000;
const buf = await readFile(path);
if (buf.length > MAX_BYTES) {
  return {
    content: [{
      type: "text",
      text: `File is ${buf.length} bytes — too large. Showing first ${MAX_BYTES}:\n\n`
            + buf.subarray(0, MAX_BYTES).toString("utf8"),
    }],
  };
}
```

Directory listings need a cap on entry count, search results need a cap on matches, and anything else unbounded needs one too.

**Finding 3: output is returned unredacted.** Tool results flow into the chat transcript, where the user and any log export can see them. Sensitive content should be redacted before the handler returns.